`target` is an object within a Claude API federation rule, which mints an OAuth access token for its resolved target. In the example response of the beta Get Federation Rule endpoint, `target` describes a service account:

```json
"target": {
  "service_account_id": "svac_01SDCCSbTxrXDpWc1phhtcfK",
  "type": "service_account",
  "service_account_name": "service_account_name"
}
```

Its `type` is `"service_account"`, its `service_account_id` begins with `svac_`, and `service_account_name` carries a placeholder value.